**`subject_prefix` with an IAM role wildcard**

A `subject_prefix` of `arn:aws:iam::123456789012:role/*` in a Claude API Workload Identity Federation rule matches all IAM roles in that AWS account. As a result, any principal able to assume any matching role can obtain a federated Anthropic token. To keep other roles out, specify the complete role ARN and omit the trailing `*`:

```json
{ "subject_prefix": "arn:aws:iam::<account>:role/<role-name>" }
```